**Troubleshooting: the proxy isn't adding credentials to an Agent SDK or Claude Code agent's requests**

*Symptom 1: Claude API calls are modified correctly, but requests to GitHub, an npm registry or an internal API arrive without credentials.*

The two kinds of traffic reach the proxy differently. With `ANTHROPIC_BASE_URL`, Claude API requests arrive in plaintext and can be inspected and edited. Other HTTPS traffic is often encrypted end-to-end, so a proxy configured through `HTTP_PROXY` only relays an opaque TLS tunnel and can't inject anything. Modifying that traffic takes a TLS-terminating proxy whose CA certificate the agent trusts.

*Symptom 2: curl, pip, npm and git go through the proxy, but a Node.js script never shows up there.*

Not every program reads `HTTP_PROXY` and `HTTPS_PROXY`, and some connect directly. Node.js `fetch()` ignores these variables by default. In Node 24+, set `NODE_USE_ENV_PROXY=1` to enable support.

*Symptom 3: another tool keeps bypassing the variables.*

Two fixes apply. You can use proxychains to intercept the tool's network calls, or configure iptables to redirect outbound traffic to a transparent proxy. A transparent proxy intercepts traffic at the network level, so the client needs no configuration, whereas a regular proxy expects clients to connect explicitly and speak HTTP CONNECT or SOCKS. Squid or mitmproxy in transparent mode can accept raw redirected TCP connections.

*Symptom 4: proxychains or iptables is in place and credentials are still missing.*

Both techniques only make sure that traffic reaches the proxy. The TLS-terminating proxy and the trusted CA certificate are still required.